A Cloud Storage bucket can be set for a Google Cloud project and still go unused by Enterprise Frontier Safeguards (EFS), the beta offering for Claude on Google Cloud's Agent Platform. Two steps are needed. The first is setting the bucket through the Claude API's beta data controls API. The second, covered in the setup guide from the Anthropic account team, is the project opt-in.